An instruction such as "keep this one reply to a short list" matters for the current turn and not for the ones after it. Claude Platform has a mid-conversation system instruction that stops applying at the next user message. The application can leave it in the conversation history, where it then renders nothing and adds no input token cost. Its name is the turn-scoped system message.